As a law student finishes sessions, the bar-prep, flashcards, drill and irac skills of Anthropic's claude-for-legal Law Student plugin append results to a list that begins empty:

```yaml
session_history: []  # appended by bar-prep, flashcards, drill, irac as sessions complete
```

The same file describes what was planned. Every scheduled date lists sessions by `subject`, `method` and `duration_min`, adding `n_questions` for MBE sessions. Every subject has a `priority`, `weekly_hours` and a `methods` list, and every phase has a `name`, `start`, `end` and `focus`. That file is `study-plan.yaml`, written by the study-plan skill.